The Foundry Preview is the former name of what Anthropic now calls "hosted on Anthropic". It is one of two options for running Claude models through Microsoft's Foundry platform, the other being "hosted on Azure", in which the models run within a customer's own Azure environment. Together they make up the two ways to run Claude in Microsoft Foundry.